A bot proposes dependency updates for a food-bank inventory system written in Ruby. The maintainer merges small version bumps without much review and is deciding whether the `anthropic` gem qualifies. One proposed update shows edits to files ending in `.rbs` and `.rbi`, yet the major version number hasn't moved.

That is consistent with the Anthropic Ruby SDK's versioning policy. The package follows SemVer (semantic versioning) conventions, with one stated clarification: improvements to the `*.rbi` and `*.rbs` type definitions count as non-breaking changes. These files describe the SDK's types and are non-runtime, and the RBI definitions are what Sorbet reads.

An improvement to them can therefore arrive without a new major version. If the inventory system checks its code against those definitions, the maintainer should run the type checker on each gem update, including the small ones, before merging.